**`.claude/settings.local.json` in Claude Code**

`.claude/settings.local.json` stores your personal Claude Code settings for one project. Its JSON format is the same as that of `settings.json`. The file is gitignored when Claude Code saves a setting to it, and as a personal file it should stay out of your commits. In settings precedence it ranks above the project's `.claude/settings.json`.